**Architecture mismatch in a Claude Code install**

An architecture mismatch is one cause of Claude Code's `Illegal instruction` error. It means the installer downloaded the wrong binary for the processor, such as an x86 binary on an ARM server. On macOS or Linux, check the machine's architecture with:

```bash
uname -m
```

In PowerShell, use:

```powershell
$env:PROCESSOR_ARCHITECTURE
```

If the result differs from the binary you received, file a GitHub issue at github.com/anthropics/claude-code/issues and include the output. Alternative install methods won't resolve it.